Who executes a tool call depends on which Anthropic-provided tool an agent on the Claude API uses. The developer's own code does the executing for three of them, bash, text editor and memory, which makes them client-side. Anthropic's infrastructure does it for code execution and for web search and web fetch, which makes those server-side. One tool can go either way: computer use may be run as a client-side tool or as a server-side tool.